Two numbers shifted overnight in a film studio's training summary. An editor's Claude course from months ago appeared for the first time, and a colorist's finished course disappeared.

Both changes fit how the Admin API lists Claude Academy enrollments. When a member moves an enrollment from a personal account to your organization, it counts toward your organization and is listed from then on. The move can also set `updated_at`, which is the latest of several events, including that one, while `created_at` still shows when the editor first enrolled.

Disappearance has its own causes. An enrollment is deleted when the member deletes their Claude Academy data or their Claude account, and the list covers current members only. The studio's summary should allow for old enrollments arriving late and for previously seen `id` values no longer being returned.